`GetMemoryStore` exposes contents as well as metadata on Claude Platform on AWS. This AWS IAM action (prefix `aws-external-anthropic`) authorizes five routes: the store, its memories and its memory version history.

```text
GET /v1/memory_stores/{id}
GET /v1/memory_stores/{id}/memories
GET /v1/memory_stores/{id}/memories/{id}
GET /v1/memory_stores/{id}/memory_versions
GET /v1/memory_stores/{id}/memory_versions/{id}
```

Three managed policies grant it through their `Get*` wildcards: `AnthropicReadOnlyAccess`, `AnthropicInferenceAccess` and `AnthropicLimitedAccess`.